**Narrowing the shell-command gap in Claude Code file protection**

A hook matching `Edit|Write` leaves shell commands free to modify protected files. Claude Code offers two further layers. The first stops some of those commands: list an `Edit` deny rule for each path in the `permissions.deny` part of `.claude/settings.json`, for instance `Edit(/.env)` for the project root's `.env`. Because other ways of changing `.env` survive those rules, the second layer restricts which files commands may write to, and that layer is the sandbox.